**Session budget updates that return 400**

The `budget` field on a Claude Managed Agents (beta) session sets a hard cap on list cost, the session's consumption priced at public list rates. Three ways of setting it are rejected with a 400 error:

* choosing a value equal to or lower than the list cost the session has already consumed
* adding a budget to a session that was created without one
* adding a budget back after it has been removed